A profile id is what connects a user profile to a message request on the Claude API. In C#, the Anthropic SDK handles profiles without a beta path: `client.UserProfiles.Create(...)` creates one, `.Retrieve(id)` fetches one by its id, and `.List()` lists them. The returned id is then set on the request's `MessageCreateParams`, in the property spelled with a capital `ID`, `UserProfileID`.

```csharp
// profileId is the id returned through client.UserProfiles
UserProfileID = profileId,
```